A grant writer keeps her drafts in a folder and discusses them with Claude in ordinary conversations. IT moved her to a new computer last night by transferring her folders, and she wants those conversations to use the drafts as before.

In Claude Desktop on third-party (3P), an administrator's copy of the user's data to a new device moves projects, but the user has to select the folders again in each project that she uses from Chat. In each such project she does the following:

1. Click **Add** next to **Folder**.
2. Select **Choose a different folder**. If the menu shows **Choose a folder** instead, select that first.
3. Select the same folders that the project used on the old device.
4. Start a new conversation in the project.